A pet-food manufacturer moves its recipe-formulation MCP server into a Kubernetes cluster whose Service range lies outside the RFC 1918 private ranges. Now `mcp-proxy`, the proxy in the Claude Enterprise MCP tunnel stack, logs `IP validation failed` for that server.

First the developer confirms that the logged address really belongs to the cluster's Service range, since an address that isn't legitimate should not be allowed. Then, with IP validation still on, the developer lists the narrowest covering range in `upstream.allowed_ips`. The supplier server on a `10.x` address needs its range listed too, because the list replaces the default ranges.

```yaml
upstream:
  allowed_ips:
    - 10.0.0.0/8
    - 100.64.12.0/22
```

The lines go under `gateway.config` in `values.yaml` on Helm, or at the top level of `config/mcp-proxy.yaml` on Docker Compose, without a second `upstream` key. The change must then be applied.